**Claude Code v2.1.290 and replies stuck in progress**

Claude Code v2.1.290 is the version from which a cut-off stream still delivers `message_stop`, the event that closes a streamed message. Before v2.1.290, a cut stream could end the turn with no `message_stop`, so a reply rendered from Claude Agent SDK stream events could remain displayed as in progress. Because the Agent SDK bundles Claude Code, the remedy is to update the SDK: TypeScript v0.3.290 or Python v0.2.164 onward include v2.1.290 or later.